Meeting assets retrieval on the Zoom MCP server can fail even when the access token is valid. The "Common Errors — Zoom MCP Server" guide in the partner-built Zoom plugin for Claude says this most often means one of three things: the scope `meeting:read:assets` is missing, the `meetingId` was guessed instead of being the right UUID or numeric ID, or the user does not have access to that meeting's assets.